**Q: In most tools "archive" means hidden but restorable. Same deal for Claude Managed Agents memory stores?**

Not here: archiving a memory store is permanent, with no unarchive operation. A memory store (public beta) is a workspace-scoped collection of text documents that persists across agent sessions. Once it is archived:

- It can't be attached to new sessions.
- The store itself can't be updated.
- Its memories can't be created or updated.

Sessions that already had the store attached keep their attachment, but the store rejects their new memory writes. Archive only when no future session needs the store and no running agent still has notes to save. Reading and deleting memories through the API remains possible afterwards.